**I set an advisor in Claude Code, but my main model never consults it. Is something blocking it?**

Possibly. The pairing between your main model and the advisor (the second model Claude consults, now deprecated) is validated twice: by Claude Code before it sends a request, then again by the API. Claude Code leaves the advisor off in two situations:

* **The advisor ranks below the main model.** It isn't attached to the main model's requests, and both the `/advisor` command output and a notification tell you so. Subagents whose own model satisfies the pairing may still use it.
* **A model is unrecognized.** If Claude Code doesn't recognize the main model or the advisor model, the advisor isn't attached.

Even with a valid pairing, Claude decides when to call it.